Remove User, the beta Claude API endpoint that removes a member from an organization, can be called from a shell with curl. The command targets `https://api.anthropic.com/v1/organizations/users/$USER_ID`, sets the method with `-X DELETE`, sends the optional `anthropic-version` header, and passes the API key as a Bearer token in the `Authorization` header.

```bash
curl https://api.anthropic.com/v1/organizations/users/$USER_ID \
    -X DELETE \
    -H 'anthropic-version: 2026-10-21' \
    -H "Authorization: Bearer $ANTHROPIC_API_KEY"
```